Having a working SPIFFE deployment, such as SPIRE, covers only part of what it takes to let workloads authenticate to the Claude API through Workload Identity Federation. Whoever does the setup must also be allowed to create a service account, a federation issuer and a federation rule on Anthropic's side. That permission applies to your Anthropic organization in the Claude Console.